**Q: I'm new to the Jira API and keep seeing names like `customfield_` followed by a number in issue JSON. How do I find out what those are, and what fields my site has?**

Those are custom fields, which Jira Cloud names in the pattern `customfield_NNNNN`. The endpoint reference in the jira-api skill, part of the jira plugin in Anthropic's claude-tag-plugins repository, lists `GET /rest/api/3/field` for this job. It returns every field, both system and custom, each with its `id`, `key`, `name` and `schema`, so you can match a numbered ID to a readable name.

To narrow the list, use `GET /rest/api/3/field/search`. It takes three params: `query`, `type` (either `custom` or `system`) and `orderBy`.

```
GET /rest/api/3/field
GET /rest/api/3/field/search?type=custom
```